An organization that has HIPAA readiness enabled cannot retrieve Plugin versions over Anthropic's API, and neither can a Claude Platform (Claude Console) organization. Access is limited to Claude Enterprise organizations. This restriction covers the whole Plugins API, so it also governs Get Plugin Version, the endpoint that returns either a chosen version of a Plugin or its newest one.